Placing the native Zoom Meeting SDK by hand may be required in some React Native projects, and the version number to check is `6.4.5`. The partner-built Zoom plugin for Claude (anthropics/knowledge-work-plugins) says in its Meeting SDK React Native setup guide that the docs note this possibility for wrapper versions older than `6.4.5`. The wording is "may be required", not a certainty. The wrapper meant here is `@zoom/meetingsdk-react-native`.